The link-review command in the anthropics/claude-cookbooks repository, `.claude/commands/link-review.md`, ends by telling Claude where its review goes. In a bold instruction marked IMPORTANT, it directs Claude to post the review as a comment on the pull request, using this GitHub CLI command:

```
gh pr comment $PR_NUMBER --body "your review content"
```

Here `$PR_NUMBER` stands for the pull request's number, and the text passed to `--body` is the review itself.